Proof of theft isn't required before acting on a Claude Enterprise MCP tunnel credential. Suspecting that a setup or connect token was copied is enough, and so is finding one in a place that other people can read. When just one token type is involved, you revoke it and then audit the certificates and tokens on the tunnel. A leaked connect token adds a final rollout of replacement connect tokens. Together these steps form the leaked-token response.